**About 10K schema tokens: a dividing line for Claude tool sets**

Roughly 10K tokens of tool definitions marks the point to check when tool schemas appear in a Claude API cost profile. An agent with a handful of compact tools falls beneath it, and making the model search for tools would add work without producing savings. An agent wired to a long list of integrations, or to a few very large schemas, can land well above it. For that second agent the fitting lever is tool search with `defer_loading`.